Halfway through a travel-planning chat, an application on the Claude API needs to tell Claude that the budget rules have changed. Editing the original `system` text would alter something already sent, and that can restart the prompt cache for the conversation. Appending the new rule and leaving earlier content as it was follows the append-only pattern that keeps the cache usable. The form provided for this is the mid-conversation system message.